**Q: Hi! I'm getting ready to put my first app on Product Hunt, and someone told me the Claude plugin has tools for that. Which ones deal with my own launch?**

The Product Hunt plugin for Claude includes launch-related tools named `start_launch`, `open_launch_editor`, `prepare_launch_asset`, `submit_launch`, `update_launch` and `list_my_launches`. All six appear among the 18 tools on the plugin's Claude marketplace listing, which shows their names but no further detail about each one. The listing does say that people who have built something new can share it with the Product Hunt community, creating and managing launches directly from their assistant.